**Showing a waiting indicator at the right moment**

Front-end developer Sofia streams an agent's output into a chat window. The screen goes still while the agent waits on the API, and users think it has frozen. Her workaround is a timer that shows a spinner after two quiet seconds.

The Claude Agent SDK for TypeScript can signal that moment directly. Version 0.2.108 added `'requesting'` to the `SDKStatus` type. A status message with that value is emitted before each API request in the stream:

```ts
{type:'system', subtype:'status', status:'requesting'}
```

The message depends on one condition: the `includePartialMessages` option must be enabled. Sofia turns that option on, checks incoming messages for the `system` type, `status` subtype and `requesting` status, and shows her spinner when one arrives instead of relying on the timer.